The tres-export-3rd-party-contacts skill in the TRES Finance plugin for Claude Code infers each address's blockchain network from its format. When an address matches none of the known patterns, the skill sets its Network value to "Unknown". The address is not skipped and remains in the exported workbook, because it is still a valid counterparty.